MCPB is a local Model Context Protocol (MCP) server packaged with its runtime, so that users don't need Node or Python installed. The decision matrix in the `build-mcp-server` skill, from Anthropic's `mcp-server-dev` plugin, recommends it for driving a local desktop app, paired with one tool per action. It also recommends MCPB for reading or writing the local filesystem, but there it fixes no tool pattern: the entry reads "Depends on surface", meaning the size of the action surface.